A member of a hospital ethics committee notices that a known side effect, already described in the consent form, is turning up far more often than the form suggests. She asks whether something already listed can still count as a surprise.

The clinical-trial-protocol skill in Anthropic's anthropics/healthcare repository includes a clinical protocol template whose section 8.4.1 gives the Office for Human Research Protections (OHRP) definition of an unanticipated problem as example text. There, "unexpected" is judged in terms of nature, severity or frequency, so frequency counts. The judgment is made against two things: the research procedures described in protocol-related documents, such as the Institutional Review Board (IRB)-approved research protocol and informed consent document, and the characteristics of the participant population being studied. She compares the observed rate with both. Being unexpected is one of three criteria, and all of them must be met.